**If I run /aso-audit from the AppFollow AI Toolkit plugin in Claude, will I find out what it costs before it starts spending credits?**

You will. The /aso-audit command states the credit cost before it makes the first paid call, so the figure is in front of you ahead of any paid step. The command runs a read-only ASO audit of a single app. Its output has eight scored checks for each market, along with up to three dated priorities. Three is the ceiling, so a given audit may return fewer.